**Q: A colleague's notes say step one for any self-hosted worker is generating an environment key in the Claude Console. We're on Claude Models on Google Cloud (Anthropic managed). Does that step apply to us?**

It doesn't. An environment key is the credential that a Claude Managed Agents (beta) worker normally authenticates with, and the worker is the program that runs the agent's bash and file tool calls on your machines. On Claude Models on Google Cloud (Anthropic managed), the worker presents the platform's credentials instead, with no environment key involved. Claude Platform on AWS follows the same rule. Those notes describe the general self-hosted setup, so on these two platforms replace the key step with the platform's worker authentication.